**Q: I skipped cost when choosing metrics in `/claude-api build-eval`. I assume that data was never captured, so a cost column for my Claude app's eval is off the table now?**

That assumption is mistaken. The metrics you picked became `perf_fields` in `_state.json`, and that selection decides only what gets displayed in the report's full viewer and in hillclimb's status table.

Recording works independently of it for two fields. The eval runner saves `model` and `usage` no matter which metrics you selected. Because both are already captured, `cost_usd` can be added later if you change your mind, even though cost wasn't among your original picks. Leaving it out at the start hid the column from view without closing off the option.